**My guess is that a product manager who builds agents on her own product is only doing it to improve the product. Is that Jess Yan's whole argument?**

That is only half of it. Jess Yan, who manages Claude Managed Agents, describes a "two-pronged payoff" and calls it her biggest unlock. The first prong concerns the product: being able to build against Managed Agents easily raises the ceiling on what she can imagine shipping next. The second concerns her own workload. Once the product is live, the same development skill lets her automate the long tail of operational work that used to stall in her backlog. Yan notes that her prototypes were initially just for shaping the product and are now changing her day-to-day work as well.